Whenever the maintainer of a board-game rules assistant touches the conversation-saving code, he builds the entire results page and clicks through transcripts looking for anything garbled.

A shorter route exists in the `/claude-api hillclimb` workflow. The full report viewer can inspect a flow, meaning one improvement loop stored under `.claude/hillclimb/`, and flag the common mistakes in its trace files without rendering a report:

```
build-report.mjs <flow> --check
```

The script is `shared/evals/report/build-report.mjs`, relative to the claude-api skill's base directory, and it runs with `node` or `bun`. Traces are the saved conversations, each meant to be a JSON list of `{role, content}` turns.

The `--check` option belongs to the full viewer only. With just `build-report-lite.mjs` on disk, he opens a linked trace file and verifies its shape by hand.